At a furniture retailer, three departments kept producing three different revenue numbers, each from a query someone had written on their own. Tomás, who leads the data team, had one approved version and wanted new dashboards to reuse it. He also wanted readers to be able to tell which charts relied on it.

Certified queries in Claude Data address both needs. The feature lets an organization's data team certify the official queries it has approved, and new dashboards can then reuse those queries. Any chart built on a certified query carries a badge, so a reader looking at a dashboard can see which charts draw on an approved query. Tomás's team would certify its revenue query, and charts built on it would show the badge. Certified queries are generally available on Team and Enterprise plans and need a data connector, such as a warehouse or CRM.